**`main.log` and Linux configuration errors in Claude Desktop**

`main.log` records why Claude Desktop on Linux rejected `/etc/claude-desktop/managed-settings.json`, the managed configuration file for third-party (3P) deployments. It also names any key that fails schema validation. The log is in `~/.config/Claude/logs/`, or in `~/.config/Claude-3p/logs/` once the app is running in 3P mode. Searching it for `managed-settings.json` finds the rejection reason.